**We run several organizations under one parent. I just made a new Admin API key in the Claude Console and it only reaches one of them. How do I get a key for all of them?**

Create it at admin.claude.com under Centralized Management, which has been out of beta since December 8, 2026. Two conditions apply: your parent organization must be enrolled, and it must include a Claude Enterprise organization. Once both hold, Admin API keys that you create at admin.claude.com work across all of the parent's organizations.

What you saw is expected, because new Admin API keys from claude.ai and the Claude Console cover one organization. Keys that already existed keep their access.